Colleagues who want to create an AI agent jointly, test it, publish it and keep improving it as a team can do so in Gumloop, according to the platform's Claude Marketplace listing. The improvement draws on knowledge and skills held in common. Sharing in Gumloop extends across the company and covers the agents themselves along with the skills and knowledge.